**Q: My test cases for evaluating a Claude prompt only have a task description. Some want JSON, some want Python, some want a regex. How is my grading code supposed to know which is which?**

You tell it in the dataset. For code-based grading, where program code checks the format and syntax of Claude's output, each test case has to state its expected output format in a `format` field:

```json
{
    "task": "Description of task",
    "format": "python"
}
```

Set the field to "json", "python", or "regex", depending on the type of output you expect from that particular task. Update your dataset generation prompt, the prompt that creates the test cases, so it includes the `format` field alongside `task`.